**Decision Guide: Does the kotlin-lsp Plugin Fit Your Project?**

The kotlin-lsp plugin is one of Anthropic's own plugins in the GitHub repository anthropics/claude-plugins-official. Three questions help a Claude Code user decide whether it applies.

*Does the project contain files with a supported extension?*
The plugin lists two extensions, `.kt` and `.kts`. A project with files ending in either one falls within its scope. No other extension appears in the plugin's list of supported ones.

*Does its purpose match the need?*
This is a language server plugin, meaning that it connects Claude Code to a program that examines code in a particular language, here Kotlin. What it provides is code intelligence, refactoring, and analysis. Someone who wants Claude Code to have those abilities in Kotlin code is the intended user.

*Can the required program be installed?*
The plugin relies on a separately installed command-line tool, the Kotlin LSP CLI. Its README gives a single installation command, which uses `brew`:

```bash
brew install JetBrains/utils/kotlin-lsp
```

Three names are involved, and they are easy to confuse. The plugin sits at `plugins/kotlin-lsp` in Anthropic's repository, the package passed to `brew install` is `JetBrains/utils/kotlin-lsp`, and the Kotlin LSP project is on GitHub at github.com/Kotlin/kotlin-lsp.

If all three answers are yes, the plugin fits. One general caution from the repository still applies: make sure you trust a plugin before installing, updating, or using it.